**Caching a Claude prompt without marking any blocks**

Developers who want prompt caching's savings but do not wish to pick blocks by hand can add one argument to `client.messages.create()` in the Python SDK. Given `cache_control` at the top level, the Claude API caches the request's last cacheable block on its own. This approach is called automatic caching, and it is the recommended option.

```python
client.messages.create(
    model="claude-opus-5-6",
    max_tokens=16000,
    system="You are an expert on this large document...",
    messages=[{"role": "user", "content": "Summarize the key points"}],
    cache_control={"type": "ephemeral"},
)
```